**Q: I'm planning my first Claude app and want it to use live web results. I assume that means running my own search backend and feeding the results in myself. Is that right?**

No, that isn't required. Since May 7, 2025, the Anthropic API has offered a web search tool, and Anthropic says developers can use it to build solutions that tap into current information without needing to manage their own web search infrastructure. You turn it on by enabling the web search tool when you make requests to the Messages API. At launch, the models that supported it were Claude 3.7 Sonnet, the upgraded Claude 3.5 Sonnet, and Claude 3.5 Haiku.